**Cloning plugins without an SSH key and scoping federated tokens**

Environments that lack a GitHub SSH key can have Claude Code fetch GitHub plugin sources over HTTPS rather than SSH. Version 2.1.141 added `CLAUDE_CODE_PLUGIN_PREFER_HTTPS` for that case.

Under workload identity federation, a federation rule may cover several workspaces, and the minted token may need to be limited to one of them. The environment variable that does so, also new in Claude Code 2.1.141, is:

```
ANTHROPIC_WORKSPACE_ID
```